**What's in the Hermoso Creators & Affiliates plugin?**

The Claude marketplace listing for Hermoso Creators & Affiliates shows four items under "What's included." One is Hermoso Creator Campaigns, which connects to app.hermoso.ai. The other three are skills:

- `find-creators` searches for creators who post about a brand's niche.
- `review-campaign-posts` goes over what creators submitted to a Hermoso creator campaign.
- `run-creator-campaign` sets up and runs a campaign in which the brand pays creators for posts about it.